**Q: Doesn't the Claude Code Migration Kit just pick default models for each phase on its own?**

It leaves that choice to you. In Anthropic's Claude Code Migration Kit, the feasibility prompt (`prompts/00-feasibility.md`) describes the model tier per phase as "a decision I make at this gate, not a default," where "I" is the person running the migration and the gate is the feasibility decision.

The report supplies a recommended tier for each phase of your repository's migration, with one line of reasoning apiece. Once you have chosen, every post-feasibility prompt, 01 through 06, takes your chosen models as explicit `[model]` parameters.